A new data manager sees that one draft form treats every top-grade reaction as automatically belonging in the category that covers death and hospitalization. She asks whether the two labels mean the same thing.

They may not. The example severity text in the NIH/FDA protocol template of the clinical-trial-protocol skill, in Anthropic's anthropics/healthcare repository, notes that the term "severe" does not necessarily equate to "serious". In that example, "severe" is the highest of three grades (Mild, Moderate, Severe) and describes events that interrupt a participant's usual daily activity and may require systemic drug therapy or other treatment. "Serious" is defined separately in section 8.3.2, where the example text, taken from the drug regulations (21 CFR 312.32 (a)), lists outcomes such as death, a life-threatening adverse event, or inpatient hospitalization. The data manager therefore keeps severity and seriousness as two separate judgments about an adverse event.